**Q: Merge conflicts in VS Code. Is there a button that hands them to Claude?**

There is, from version 2.1.331 of the Claude Code VS Code extension. The command is Resolve Merge Conflicts, and its button appears in two places:

- The **Editor Toolbar** of a file that has conflicts
- **Merge Changes** in VS Code's Source Control

Clicking the button puts a conflict-resolution request in the prompt box, the field in the Claude Code chat panel where you type messages. Its job is to draft that request for you, so look in the prompt box after you click. Resolve Merge Conflicts has no keyboard shortcut, and extension versions before v2.1.331 don't include it.